**Mock interview: building a Claude API streaming client with no SDK**

*Interviewer:* You read raw SSE from the Claude API, and your tool has `eager_input_streaming: true`. What has changed for you?

*Candidate:* The API no longer buffers the parameter, so it neither validates nor coerces it. I cannot run the tool until I have checked the input against its schema. On Claude Opus 5.6 and Claude Sonnet 5.6 a tool with `strict: true` is still checked, though its input can then arrive all at once at the end.

*Interviewer:* How do you assemble the input?

*Candidate:* I join the `partial_json` fragments from the `input_json_delta` events, run a strict `JSON.parse` on the result, and then validate the object against the schema.

*Interviewer:* Suppose that fails.

*Candidate:* I still hold the `tool_use` block, so I skip the tool and send Claude the raw text as an error result, which lets it retry:

```json
{
  "type": "tool_result",
  "tool_use_id": "toolu_01...",
  "is_error": true,
  "content": "{\"INVALID_JSON\": \"<the unparseable input you received>\"}"
}
```

*Interviewer:* You could build `content` by gluing strings together.

*Candidate:* The bad input may contain quotes, and concatenation would leave them unescaped. I serialize the wrapper with the JSON library. An SDK manual loop sends the same result after `finalMessage()` or `get_final_message()`.

*Interviewer:* Why not turn the option off and avoid broken input?

*Candidate:* That would not remove it. With buffering, the server hands over the same broken parameter as one string value. Eager mode relocates the failure to the client without creating it.